**Moving a workload to a cloud provider keeps the history rule**

A harness that rewrites earlier turns gains no exemption by calling Claude through Microsoft Foundry, Google Cloud, Amazon Bedrock or Claude Platform on AWS. All four compare replayed thinking blocks with the system prompt, tools and messages sent, on models such as Opus 5.5 and later. What may differ is whether the opt-in controls exist there. Confirm that on the page for each beta, which names its platforms; where a beta is offered, its header name needs no change. The rule being applied is the preserved-thinking check.